**`max_tokens` for claude-opus-5-6 with auto-compaction on: what number?**

At least 16,000. If you run at the `xhigh` or `max` effort level, raise it to at least 64,000 and stream the response.

The reason is that Claude Opus 5.6 writes long summaries. Threshold compaction, the beta Messages API feature (header `compact-2026-01-12`, edit `compact_20260112`) that summarizes older context once input tokens hit a threshold, counts the summary against the request's `max_tokens`. When the limit is too low, the summary can be truncated or absent, and the API gives you no error to catch. These two figures apply specifically to Claude Opus 5.6.